**Recipe: adding a task budget to an existing Python agent on the Claude API**

You have a documentation-update agent built with the Python SDK, and each job should stay within a known time or cost range. This recipe adds a task budget, a beta feature that gives Claude an advisory token allowance for a whole agentic loop (the work it does before awaiting the next human response).

**Check the fit.** Budgets work best when the model makes multiple tool calls and decisions before finalizing its output. They suit long-horizon tasks with a predictable per-task cost or latency ceiling, and tasks in which the model should manage its own token spend.

**Make the changes.**

1. Call `client.beta.messages.stream` as a context manager.
2. Pass `betas=["task-budgets-2026-03-13"]` to send the required beta header.
3. Put `task_budget` inside `output_config`, next to `effort` if you set it. Keep `max_tokens` as its own top-level argument.
4. Collect the result with `stream.get_final_message()`.

```python
client = anthropic.Anthropic()

with client.beta.messages.stream(
    model="claude-opus-5-6",
    max_tokens=128000,
    output_config={
        "effort": "high",
        "task_budget": {"type": "tokens", "total": 100000},
    },
    messages=[
        {"role": "user", "content": "Update the README to match the current CLI flags."}
    ],
    betas=["task-budgets-2026-03-13"],
) as stream:
    response = stream.get_final_message()
```

**Pick the number.** Leave `type` as `"tokens"`, its only value, and set `total` to the tokens that `claude-opus-5-6` may spend across the loop. Err on the generous side. The model receives a server-side countdown of the tokens left and paces itself against it, so skip any attempt to reproduce that countdown in your own code.